**Code review: a desktop agent headed for Microsoft Foundry**

A pull request adds a Python agent built on the SDK's computer toolset, the beta class that links your desktop driver to the computer use tool and its 17 tools. The author tested it on the Claude API, and the description says that it will ship on Microsoft Foundry (hosted on Azure). `MyDesktop` is the team's driver, `display` is its desktop, and `confirm` is the callback that approves or refuses each call.

```python
with MyDesktop(display, confirm=confirm) as desktop:
    runner = client.beta.messages.tool_runner(
        model="claude-opus-5-6",
        max_tokens=1024,
        tools=[desktop],
        messages=[{"role": "user", "content": "Type a greeting in the open text editor."}],
        stream=True,
    )
    for stream in runner:
        print(stream.get_final_message())
```

**Comment 1: the model does not match the target.** Claude Opus 5.6 is supported for this toolset on the Claude API, but the Azure-hosted Foundry offering doesn't list it. That offering covers seven models: Claude Opus 5.5, Opus 5, Opus 4.8, Sonnet 5.6, Sonnet 5.5, Sonnet 5, and Haiku 5.5. Swapping to a Fable or Mythos model would not help, since neither family is listed there.

**Comment 2: two fixes are open.** Move to one of those seven, such as Claude Opus 5.5. Alternatively, target Microsoft Foundry (hosted on Anthropic), which shares the fourteen-model list of the Claude API and both Google Cloud offerings. That list adds Opus 5.6, Fable 5.2, Fable 5.1, Fable 5, Mythos 5.2, Mythos 5.1, and Mythos 5 to the seven above.